**Q: Writing my first `--on-work` script for Managed Agents. I expected the job as `$1`. How is it actually delivered?**

It comes through standard input and the environment. In self-hosted Claude Managed Agents (beta), `--on-work` tells `ant beta:worker poll` to call your script for each claimed work item instead of running tools in process. The work item arrives as JSON on standard input, and session details arrive as environment variables.

The poller sets `ANTHROPIC_SESSION_ID` (the session that the work item represents) and `ANTHROPIC_WORK_ID` (the claimed work item). It also passes along `ANTHROPIC_ENVIRONMENT_ID` and `ANTHROPIC_ENVIRONMENT_KEY`. It does not set `ANTHROPIC_WORK_SECRET`, which is yours to forward.

```bash
#!/bin/bash
work_item="$(cat)"   # JSON from standard input
echo "work $ANTHROPIC_WORK_ID, session $ANTHROPIC_SESSION_ID"
```